**Q: Honestly, if the number is correct, why does it matter whether Claude works it out in Python and pastes it in? Does the lbo-model skill allow that shortcut?**

It doesn't. A core principle of the lbo-model skill in Anthropic's anthropics/financial-services repository is that every calculation must be an Excel formula, never a value computed in Python and hardcoded into a cell. With openpyxl:

```python
cell.value = "=B5*B6"  # formula string: required
cell.value = 1250      # computed result: not allowed
```

The reason given is that the leveraged buyout model must be dynamic and update when inputs change. In the same spirit, numbers that should come from other cells must be cell references rather than typed values.